**"Does not take this kind of project yet" from the Compliance API**

*Q: I'm new to this. The project ID is real, I copied it carefully, yet the Claude Compliance API remote session list refuses it. What kind of project does it want?*

You most likely sent the ID of a classic project. The `project_ids[]` filter on `GET /v1/compliance/apps/sessions/remote` accepts only IDs of projects in the new projects experience. A classic project ID gets a 400 `invalid_request_error`:

```text
project_ids[] does not take this kind of project yet. Each session names its project in claude_project_id.
```

The workaround is to list remote (cloud) sessions without `project_ids[]` and keep the ones whose `claude_project_id` matches your project. Be aware that the unfiltered list omits some sessions.